Someone on a speechwriting agency's tech team proposes running its background-research agent on Claude Fable 5.2, the frontier model, at `high` effort. The developer checks Anthropic's DeepResearch Bench II results from November 3, 2026, which measure research agents. Fable 5.2 was run before its release, on 46 of the 50 tasks and without the four biology tasks.

On the 44 fully graded tasks it scored 57.7% for $4.86 USD per task. Against Claude Sonnet 5.5 at `high`, that was 0.5 points higher, with a 95% interval of -1.2 to 2.2 that includes zero, at 4.3 times the cost. Against Claude Opus 5.5 at `medium`, it was 1.9 points lower (-3.6 to -0.2) at 2.9 times the cost.

She puts Sonnet 5.5 and Opus 5.5 into the agency's trial beside Fable 5.2 and compares score and cost per task.